"Where do I sign?" A solo developer launching a recipe-planning app on the Claude API had drafted an email asking Anthropic to send its data processing paperwork for signature, and he was holding his launch until a reply arrived.

The acceptance step he was waiting for happens through Anthropic's Commercial Terms of Service. A customer who accepts those terms also accepts Anthropic's Data Processing Addendum (DPA), because the DPA is automatically incorporated into them. Once the developer accepts the Commercial Terms of Service for his Claude API use, the DPA has been accepted along with them.

One exception matters. When Claude is accessed via a third-party platform or service provider, that use is governed by the third-party platform's terms of service, so a developer on that route should read the platform's terms.